**Auditing the `tools` array in a Claude Haiku 3 codebase before we adopt Claude Haiku 5.5. Which version strings specific to these older models should I flag?**

Flag two of them, if your Messages API requests use those tools.

For code execution, look for `code_execution_20250522`, the Python-only version. Claude Haiku 5.5 accepts `code_execution_20250825` and later versions, so move to one of those.

For the text editor tool, move to `text_editor_20250728`. Its tool name is `str_replace_based_edit_tool`, and it has no `undo_edit` command.

Both upgrades apply whether you start from Claude Haiku 3 or Claude Haiku 3.5. They come on top of the Claude Haiku 4.5 migration changes, which include replacing `computer_20250124` with the `computer_toolset_20260801` toolset if you use computer use.